**Who drives the requests when tools run asynchronously?**

The application's own code does. With async tools on the Claude API, a developer writes the loop that makes direct Messages API calls and passes tool results back, including the ones that arrive late. A project that planned to hand this job to SDK tooling has to change that plan, since the SDK's tool runner is unavailable for async tools.